**Tracking a to-do item in HubSpot's CRM API**

A to-do item in HubSpot has six key properties, covering its subject, body, status, priority, type and timestamp. The API names are `hs_task_subject`, `hs_task_body`, `hs_task_status`, `hs_task_priority`, `hs_task_type` and `hs_timestamp`, and the object holding them is `tasks`, as listed in the `hubspot` plugin's endpoint reference in anthropics/claude-tag-plugins. Progress is held in the status property, with values such as `NOT_STARTED` and `COMPLETED`. Marking one finished is an ordinary v3 update:

```
PATCH /crm/v3/objects/tasks/{id}
{"properties": {"hs_task_status": "COMPLETED"}}
```